The "Custom" role setting determines whether custom roles apply to a member of a Claude Enterprise organization. Only members whose role is set to "Custom" are affected by custom roles, the permission sets that grant or restrict features. A member with the User, Admin, or Owner role gets permissions directly from that role, and custom roles play no part in that member's access.